`putAdditionalHeader()` and `putAdditionalQueryParam()` attach an undocumented header or query parameter to a Claude API request when called on a params builder in the Anthropic Java SDK. The built object exposes them afterward through `_additionalHeaders()` and `_additionalQueryParams()`. Because a value passed in can replace one that the client sets, such as a header, both methods are meant for trusted input data only.

```java
MessageCreateParams params = MessageCreateParams.builder()
    .maxTokens(1024L)
    .addUserMessage("Hello, Claude")
    .model(Model.CLAUDE_OPUS_5_6)
    .putAdditionalHeader("Secret-Header", "42")
    .putAdditionalQueryParam("secret_query_param", "42")
    .build();
```